**Q: I run the same call transcript theme analysis in Claude Cowork every quarter. How do I keep my setup from one quarter to the next?**

Create a Cowork project from your working folder, meaning the folder that holds your transcript exports, prior briefs and theme taxonomy. The project keeps your taxonomy, instructions and memory attached, so they are there when the next quarter's calls arrive. For a single analysis, pointing Cowork at the folder is enough: it reads the transcripts in place and writes the themes brief back there. The project is the recommended step once the analysis becomes a quarterly routine.